**Q: I build long-running agents, and I'm curious about the Sol tomato project. I assumed it was just Claude holding one giant conversation history the whole time. Was that the whole design?**

No. The Code with Claude session "Claude and Sol the Trophy Tomato" names three components in the system that, by its description, let Claude keep a tomato plant alive for 100 days with zero human intervention. The first is a sensor-to-actuator loop, which links sensor readings to devices that take physical action. The second is self-compacting context, which sustained a months-long conversation by condensing it. The third is a guardian daemon, a background process that provided fail-safe recovery. A long conversation was part of the design, but it was compacted and ran alongside the other two pieces.